**"Hey, I'm back! I need a bag for work."**

That message, from the April 24, 2026 Claude Cookbook shopping example, said nothing about color, price or material. Even so, the agent (default model `claude-sonnet-4-6`) answered with earth tones, a budget under $200 and vegan leather only in mind. Before recommending anything, it had listed `/mnt/memory/shopper-preferences/` and opened `preferences.md`. The session was new, but it was attached to the same Claude Managed Agents memory store, the public beta container of text files that the first session had written to.